A lone developer at a meal-delivery startup is handed a ticket with two lines. The company's mobile app has to be hooked up to its messaging platform, Customer.io, and that platform has to be linked to the data warehouse and to the system the sales team uses to track customers. She wonders whether Claude can help with such technical work or only with writing emails.

The Customer.io plugin in the Claude marketplace covers both lines. Its listing says that users can "add the SDKs to your apps, and set up integrations with your data warehouse, CRM and other tools." SDKs are software development kits, and a CRM is a customer relationship management system like the one her sales team uses.

She would connect Claude to Customer.io through the plugin, which uses the official MCP connector, then add the Customer.io SDKs to the app and set up the warehouse and CRM integrations.